A maintenance systems analyst is loading tickets from the plant's upkeep software into a joined workbook and has to label where each row originated. Some older rows say `limble`, and he wonders whether they are still valid.

In the claude-for-manufacturing plugin's consolidated dataset, the workbook emitted by `data-consolidate`, that label goes in the required `source_system` column, which every entity tab carries. The contract lists its values:

```
netsuite
infor_m3
cmms
mes_export
historian_export
qms_export
planning_export
manual
```

The value `cmms` covers any CMMS connector, so his new rows use it whichever maintenance connector supplied them. The older rows stand, because `limble` is accepted from earlier versions. The column works together with `source_ref`, which gives the file and row or the connector record ID, so that the origin of any number can be named.